Which identifier goes into the yes-or-no reply, and under what key? A developer of a dog-grooming salon's reminder agent gets stuck on this when the held action turns out to be the salon's own text-message function.

In Claude Managed Agents (beta header `managed-agents-2026-04-01`), the reply is a `user.tool_confirmation` event, and its `tool_use_id` is the `id` of the paused event. That holds for all three types that can pause: `agent.tool_use`, `agent.mcp_tool_use` and `agent.custom_tool_use`.

```json
{"type": "user.tool_confirmation", "tool_use_id": "sevt_abc123", "result": "deny"}
```

The key stays `tool_use_id` even here, where the paused call is to a custom tool (one that the client runs). The similar-looking `custom_tool_use_id` belongs to a different event, `user.custom_tool_result`, which returns a custom tool's output. The confirmation goes inside an `events` array in a POST to `/v1/sessions/$SESSION_ID/events`, with `result` set to `allow` or `deny`.